`DisableKey`, despite its name, does not disable anything in AWS KMS. On Claude Platform on AWS, this IAM action authorizes removing a customer-managed encryption key (CMEK) registration, and the removal is rejected as long as any workspace still uses the key. Its sibling actions, `RegisterKey`, `GetKey`, `ListKeys`, and `UpdateKey`, also work on registrations, meaning the organization's record of which AWS KMS key ARNs are registered. None of the five creates, changes, or disables a key in AWS KMS.